When a business owner postpones a flag during month-end close, for example by saying "mark that as 'to review later'", the item is still open and must not vanish without notice. Anthropic's month-end-prep skill, in the small-business plugin, has Claude carry each deferred item into the close packet that the owner files or shares with an accountant. The place for these items is the Action Items sheet.